Every Monday, a sales lead at a solar installation company prepares for her team meeting. Amara needs to know which visits are booked and where each potential deal stands, and all of it lives in GoHighLevel.

She can turn to makebox-ghl-calendar-sales, one of the skills in the MakeBox for GoHighLevel plugin. The plugin is listed in the Claude marketplace and connects the GoHighLevel CRM (customer relationship management system) to Claude through MakeBox MCP. This skill reviews four kinds of GoHighLevel records: calendars, appointments, sales opportunities and pipelines. It does so in an authorized location. Calendars and appointments answer Amara's question about booked visits, while sales opportunities and pipelines answer the one about deals, so a single skill covers her review once her company's location is authorized.